**Keeping upstream keys off developer machines**

A developer signed in with Claude Code carries only a short-lived JWT, not the raw key for the upstream that serves model requests. Someone who intercepts an identity provider's authorization code gains nothing from it either, as long as Proof Key for Code Exchange (PKCE) is running, which is the default. CLI sign-in relies on the device grant from RFC 8628. These protections are part of the Claude apps gateway threat model, which places the gateway within the network perimeter while withholding trust from laptops.